A status line percentage in a local Claude Code session can differ from what you get by dividing `total_input_tokens` by `context_window_size`. The reason is the denominator: the ready-made figure is measured against your auto-compact window, and it uses `context_window_size` only with auto-compact turned off. This figure is `context_window.used_percentage`. Versions of Claude Code earlier than v2.1.336 calculated it against `context_window_size`.